**We put a self-hosted environment on our `inc-*` rule in Claude Tag, and a routine in one of those channels seems stuck. No message from Claude at all. What happened?**

Check who made the routine and where. A routine that Claude created in Slack can't start a new session on an environment set by a channel rule, the name pattern that covers matching Slack channels. Its run waits, and Claude doesn't post a notice, which fits the silence you're seeing.

Other routines behave differently: any other routine in a matching channel uses the rule's environment, unless the routine has an environment of its own. Before an Owner chooses an environment on a rule, look through the matching channels for routines Claude created in Slack. Choosing **Inherit** on the rule's page stops using the environment.